The Xero plugin for Claude includes three organisation tools among the 20 on its Claude marketplace listing:

```
get_organisation_info
get_organisation_financial_year
get_connected_organisations
```

All three names use the British spelling "organisation", with an s, rather than the American "organization". The last of them uses the plural form, "organisations". Claude's access to Xero through the plugin is read-only.